**Q: My upload response says `"downloadable": false`. Did I miss a setting, or is my key short on permissions?**

Neither one explains it. The Claude Files API sets `downloadable` to `false` for files that you upload yourself. What counts is where a file came from: only files created by skills or by the code execution tool can be downloaded.

Suppose you upload a dataset and the code execution tool produces a chart from it. The chart can be downloaded, while the dataset can't. Your upload is still usable in other ways: you can reference its `file_id` in Messages requests, and list, retrieve and delete operations let you manage it. If users of your app need their originals back, serve them from your own storage.